A skeptical reviewer opens a verification dashboard and asks how she can know the checker would ever object to anything. She also asks whether it exercises real user input or only static screens.

The Verifiable React sample in Anthropic's anthropics/cwc-workshops repository includes two deliberate probe fixtures, meaning adversarial edge cases, that address both doubts. `TodoStats/inconsistent-counts` is designed to fail. It exists to prove that the framework catches lies and does not just confirm truths, so a failure there is intended. `todos.feature/whitespace-submit` drives the real form with whitespace and asserts that the count did not change. The README calls it a behavioral probe at the feature surface, since it tests what the running feature does with that input.